A logic-puzzle solver displays Claude's reasoning in a pane meant to fill gradually. On Claude Opus 5.6 the pane sits still for a while and the summary appears later, so the developer starts hunting for a buffering bug.

The delay is expected Claude API behavior. With summarized thinking, requested through `"display": "summarized"` in the `thinking` parameter, Claude Opus 5.6 and Claude Sonnet 5.6 deliver a summary only when its thinking block finishes. A placeholder printed when the block opens covers the wait in the Python SDK:

```python
with client.messages.stream(
    model="claude-opus-5-6",
    max_tokens=64000,
    thinking={"type": "adaptive", "display": "summarized"},
    messages=[{"role": "user", "content": "Analyze this problem"}]
) as stream:
    for event in stream:
        if event.type == "content_block_start":
            if event.content_block.type == "thinking":
                print("\n[Thinking...]")
        elif event.type == "content_block_delta":
            if event.delta.type == "thinking_delta":
                print(event.delta.thinking, end="", flush=True)
```

Players see "[Thinking...]" first, and the summary text follows once that block is done.